**Is the clash between citations and structured outputs a sign that citations don't mix with other Claude features?**

*I heard citations can't be used with schemas, so I assumed the feature works only on its own.*

That assumption is too broad. Citations, the Claude API feature that attaches supporting passages to Claude's claims, work with other features, including prompt caching, token counting and batch processing. The incompatibility with structured outputs has a specific cause. A cited answer interleaves citation blocks with the text output, while structured outputs hold the response to a strict JSON schema, and those constraints leave no room for the interleaving. A request that enables citations and also sets `output_config.format` gets a 400 error.